**Worked example: a marketing campaign inside one monday.com board item**

A claude.com article on monday.com (August 20, 2026) traces a marketing team's campaign production line, which runs from brief to landing page inside a single board item.

First, a note on how agents appear. Each monday agent has a name, an avatar, and access permissions and restrictions, and colleagues hand it work through triggers and mentions. monday chose this design after noticing that many enterprises want to put AI to work but often stall at an AI chat that runs parallel to where the work is actually done.

1. **People shape the input.** The marketer and content lead align on goal, audience, key message, and channels on the item.
2. **A Strategist Agent structures it.** This agent is built with monday Agents, the capability that lets teams create custom agents from prompts, choose Claude as the model, and get an agent with a name, a face, and a place on the board where anyone can assign it work. It produces a structured brief covering the campaign objective, messaging pillars, channel breakdown, and success metrics.
3. **A Landing Page Builder takes over.** Running on Claude Managed Agents in the company's own environment, it pulls the approved brief and generates a new variant of an existing landing page. The output lands on the monday item automatically.
4. **A Brand Reviewer checks it.** This Claude Managed Agent compares the page with brand guidelines and legal standards and flags anything that needs human attention.
5. **The marketing manager decides** whether to publish or refine.

Separately, monday has mapped two agents for marketing's competitive intelligence. A Competitive Intelligence Agent monitors competitors, detects and categorizes signals, and sends alerts and weekly briefings. A Battlecard Agent updates battlecards on approved signals and notifies sales immediately.